Group sync is an option in a manual SCIM sync for a Claude Enterprise organization, selectable alone or together with member sync. It updates the organization's record of which SCIM groups exist and who belongs to them. That membership determines which capabilities members with custom roles can use, and it also determines group spend limits.